Fans using a hockey club's chat assistant ask for the score while the game is still in the second period. The assistant runs on Claude, and Beatriz, who maintains it, knows that tonight's game did not exist when Claude was trained.

Tool use covers this case. It gives Claude real-time information, meaning current data that wasn't available during its training, so that answers rest on the most up-to-date information available. Without it, Claude knows only its training data and cannot access current events. Beatriz sends each fan's question with instructions on how to get live scores. Claude asks for the score of the game in question, her server fetches it from a scores API, and her application passes it back. Claude then replies to the fan using that freshly retrieved score.